The clinical-note-extract skill, in the healthcare plugin of Anthropic's anthropics/healthcare repository, tells Claude to offer to save its output after presenting the review table of values extracted from clinical notes. The offer covers `records.json` and the review itself. They can be written to the directory below or to a path of the user's choosing:

```
~/.claude/data/healthcare/clinical-note-extract/<run-id>/
```